Code written for Claude Opus 4.7 on Amazon Bedrock's `bedrock-mantle` endpoint doesn't have to be moved to a newer model by hand. Claude Code can carry out the migration of the project's code when asked. The request is one line typed into Claude Code, and it starts with the `/claude-api` command:

```text
/claude-api migrate this project to the latest Claude Opus model
```